`claude --cloud` starts a Claude Code cloud session, which clones the repository from GitHub Enterprise Server (GHES) when the git remote points there. If it fails with a clone error, ask an Owner of your Claude organization to confirm two things. First, admin setup is complete and its GitHub App is installed on the repository you're working in. Second, the hostname in **Organization settings > Git providers** matches the hostname in your git remote. GHES support is limited to Team and Enterprise plans.